**List Compliance Groups (Claude Compliance API)**

List Compliance Groups is an endpoint in the Groups part of the Claude Compliance API. It uses the HTTP GET method, and its path is `/v1/compliance/groups`:

```
GET /v1/compliance/groups
```

As its name says, the operation lists groups. The path contains no placeholder, which sets it apart from the two other group endpoints, Get Compliance Group and List Compliance Group Members, whose paths both include a `group_id`.